Teams that need scheduled triage now, in a Sentry organization that refuses user-bound OAuth tokens, have a route that avoids MCP. Sentry's REST API takes org auth tokens under the `Bearer` scheme, and an earlier design called that API by running `sentry-cli` in the sandbox with an `environment_variable` vault credential. That design is the previous revision of the Sentry triage quickstart for Claude Managed Agents, readable with `git show 97c825e:managed-agents/sentry/README.md`.